**Troubleshooting: Prize Questions from the 2025 Claude 4 Invite Sweepstakes**

These entries explain how the Official Rules of Anthropic's Claude 4 Invite Sweepstakes, a 2025 referral promotion for Claude.ai users, handled problems around winning.

**"I had many entries and never heard anything."** Entries did not guarantee a prize. The rules called for a random drawing from all eligible entries, picking 5 winners a day for 10 days, starting on or about May 27, 2025. Potential winners were told by email.

**"I saw the notification email too late."** The deadline was 72 hours from the date the notice was sent, and the reply had to include the information that Anthropic requested. Missing it meant forfeiting the prize, and Anthropic then had the option of awarding it to an alternate winner.

**"The email bounced."** A prize notification or a prize that came back as undeliverable could result in disqualification, and an alternate winner could be selected.

**"I wanted cash, or to give the prize to a friend."** Neither was allowed. The prize was four months of the Claude Max 5x Plan, worth approximately $400, and winners could not substitute or transfer it. The limit was one prize per person.

**"I was already paying for a subscription."** Current subscribers who won received a pro-rata refund, meaning a refund in proportion to the subscription time they had left. Winners who were non-paying users received the Claude Max 5x subscription at no cost.